Setting workspace geo on Claude Platform, the location for data at rest and endpoint processing, takes three steps in the Claude Console:

1. Open `platform.claude.com/settings/workspaces`.
2. Click **Create workspace**, which opens `platform.claude.com/settings/workspaces/new`.
3. Enter a name, confirm the **Workspace geo** value, and click **Create workspace**.

The value is fixed at creation, and `"us"` is currently the only one. It isn't configurable on Claude Platform on AWS or on Claude Models on Google Cloud (Anthropic managed).